# Glossary: the vocabulary of location on Claude Platform on AWS

Five terms describe "where" on Claude Platform on AWS, the offering in which Anthropic operates Claude while AWS supplies authentication, access control and billing. They are easy to confuse because only some of them affect where a model runs.

**AWS region.** Every workspace is bound to one AWS region. The region decides which gateway endpoint a client calls and where AWS-side resources, namely IAM, CloudTrail and billing, are scoped. It has no say over the location of model inference, so a workspace in `us-west-2` is not thereby limited to US data centers.

**Inference geography.** This is the setting that governs where inference happens. Two geographies are supported, US and Global.

**US geography.** Selected with the value `"us"`, it keeps inference within US data centers and carries a 1.1x pricing multiplier.

**Global geography.** Inference may be routed to any data center that Anthropic operates worldwide, at standard pricing.

**Geography controls.** They exist at two levels:

- `inference_geo` is a request parameter that sets the geography for one call. Claude 4.6 and later models support it.
- `allowed_inference_geos` and `default_inference_geo` are workspace-level controls.

The levels combine in a fixed order when a request leaves `inference_geo` out. The workspace's `default_inference_geo` is used if one has been configured, and `global` is used if none has. A call with no parameter, sent to a workspace with no default, therefore runs in the Global geography whichever AWS region hosts the workspace.